A new-parent community app serves people who ask about medicines for their babies and, just as often, about medicines for themselves while nursing. The developer is comparing models and wants to know whether Anthropic's ready-made system prompt text covers both kinds of question.

Coverage depends on the model. The medication dosing block, wrapped in `<medical_guidance>` tags, comes in model-specific versions. The ones for Claude Opus 5.6 and Claude Sonnet 5.6 handle children's over-the-counter doses and also cover over-the-counter medicine warnings for people who are pregnant or breastfeeding, in a final paragraph that begins "Separately, if a person is pregnant or breastfeeding". The Claude Fable 5.2 version has no such paragraph and contains child-dosing guidance only.

Whichever model the app ends up calling, the developer copies that model's block exactly as written. On Claude Opus 5.6 or Claude Sonnet 5.6, it addresses both audiences.